Vercel MCP and Datadog MCP each get a short entry in `mcp-servers.md`, the reference file of the claude-automation-recommender skill in the claude-code-setup plugin (repository anthropics/claude-plugins-official). MCP stands for Model Context Protocol, and MCP servers connect Claude to external tools and services. The file describes Vercel MCP as best for "Vercel deployment and configuration" and files it under Cloud Infrastructure. Datadog MCP is described as best for "APM, logs, and metrics", where APM means application performance monitoring. Both entries consist of that single best-for line, with no table of recommendation triggers.